Why did last night's cleanup job leave old Zoom calls on the calendar without reporting any problem? A support engineer finds that the script never checked whether its requests succeeded.

The Node.js examples for listing and deleting meetings in the partner-built Zoom plugin (anthropics/knowledge-work-plugins, meeting-lifecycle example) handle failure in three steps. They check `response.ok`, parse the JSON error body, and throw an Error that includes `error.message`. The delete function does it like this:

```javascript
if (!response.ok) {
  const error = await response.json();
  throw new Error(`Failed to delete meeting: ${error.message}`);
}
```

The listing function uses the same block with the text `Failed to list meetings: ${error.message}`. The prefix names the operation that failed, and the rest is the message from Zoom's error body, so the engineer's logs would show both.